An MCP (Model Context Protocol) server author who stored application state in a session could not know how long that state would last. One client might open a session for each tool call, another at each application launch, and another on each page load, and resuming a session was something almost no client did. Sessions had been in the spec for more than a year without converging on one meaning. This unpredictability of scope and lifetime is the case against sessions made in SEP-2567, the proposal created on 2026-03-11.